**The archived tunnel may not be the end of it**

Suppose an MCP tunnel in Claude Enterprise has just been archived after a compromise, and there are signs that an Owner's account may have been taken over as well. Moving straight on with the response would skip required work. The account must be secured before anything is checked, and then all tunnels are examined before the response goes further. That examination is the check of each tunnel.